**Putting updated policy JSON onto a key used with Claude**

With the revised JSON ready, listing the Claude workspaces allowed to use a customer-managed encryption key (CMEK), the remaining job is to overwrite the key's current policy. Clicking **Edit** allows the old JSON to be replaced with the new, and **Save changes** confirms it. When **Switch to policy view** shows up, click it before **Edit**. These controls are reached through the **Key policy** tab, after opening the key in the AWS KMS console at https://console.aws.amazon.com/kms.